Getting spans (units of a trace) from the Claude API itself, rather than from the Claude SDK, takes a setup step in the Claude Console. There, the OpenTelemetry page shows an "Add destination" button. In Anthropic's OpenTelemetry export, which is in beta, the thing a user adds to obtain these API spans is called an OpenTelemetry destination.